Client-side pruning has no workaround on Claude models that run the preserved-thinking check, according to the `preserved-thinking-migration` guide. Pruning collapses earlier bulky tool results into one-line extracts, which rewrites past turns. Because the check compares the conversation as sent, every thinking block after the rewritten turn becomes invalid. On these models, size tool results and images before the first request that carries them, and do later clearing through server-side context editing or compaction.